# Choosing among skills, plugins, Projects, and MCP connectors in Claude

Four features of the Claude apps extend what Claude knows or can do. Start from what you need and pick the feature whose purpose matches.

**You have a procedure for one kind of task.** Use a skill. Skills are task-specific procedures, and Claude loads one when a request matches it. A set of steps for writing a weekly status email fits here, because it is only needed when that email comes up. Skills run in Claude's code sandbox, so **Code execution and file creation** must be on.

**You have background knowledge for a whole body of work.** Use a Project. The knowledge in a Project is always loaded in that project's chats, whatever the request happens to be. This is the main contrast with a skill, which waits for a matching request.

**Claude needs to reach something outside the conversation.** Use an MCP connector. Connectors are connections that give Claude access to external services and data. A skill describes how to carry out a task, while a connector supplies the link to an outside system.

**You want several pieces at once.** Use a plugin. A plugin is a package that holds several skills together with connectors, commands, and agents, and you add all of it as one unit.

| Need | Feature |
| - | - |
| A procedure loaded on a matching request | Skill |
| Knowledge present in every chat of a project | Project |
| Access to external services and data | MCP connector |
| Skills, connectors, commands, and agents added together | Plugin |